"We cached the rulebook, so why are we running out of room?" asks a developer whose board-game rules helper sends a very long rules compendium at the top of each Claude API request. He turned on prompt caching for that prefix and assumed the cached text would no longer take up space. Prompt caching affects the price paid for those tokens. It has no effect on whether they count, and a cached prefix still occupies the context window, the text Claude can reference while generating, including its own response. His space calculation therefore has to include the full compendium along with the conversation and the output. To measure it, he can use the token counting API before sending. For chats that keep growing, server-side compaction (beta, on Claude 4.6 and later models and Claude Mythos Preview) summarizes earlier parts of the conversation.